# How to read a memory store's version history on Amazon Bedrock

A Managed Agents memory store on Amazon Bedrock keeps a version history, and the beta List Memory Versions endpoint reads it. Each memory version records one change to one memory.

**1. Address the store.** Send `GET /anthropic/v1/memory_stores/{memory_store_id}/memory_versions`. The path parameter is the store's own ID, which starts with `memstore_`.

**2. Bound the time range.** Two date-time query parameters narrow the results. `created_at[gte]` keeps versions written at the given moment or later, and `created_at[lte]` keeps versions written at the given moment or earlier. Both bounds are inclusive, so a version stamped exactly at a boundary is returned.

**3. Choose a page size.** `limit` accepts values from 1 to 100 and is 20 when omitted. If the request also sets `view=full` to include each version's text, no page holds more than 20 versions.

```bash
curl "https://bedrock.$AWS_REGION.amazonaws.com/anthropic/v1/memory_stores/$MEMORY_STORE_ID/memory_versions?limit=50&created_at%5Bgte%5D=2026-03-01T00%3A00%3A00Z" \
    -H 'anthropic-version: 2026-10-21' \
    -H 'anthropic-beta: managed-agents-2026-04-01' \
    --aws-sigv4 "aws:amz:$AWS_REGION:bedrock" \
    --user "$AWS_ACCESS_KEY_ID:$AWS_SECRET_ACCESS_KEY" \
    -H "x-amz-security-token: $AWS_SESSION_TOKEN"
```

Here `created_at%5Bgte%5D` is the percent-encoded spelling of `created_at[gte]`.

**4. Follow the cursor.** The response has two top-level fields. `data` is the array of versions, with the most recent one first. `next_page` is an opaque string that begins with `page_`. Send that string back unchanged in the `page` query parameter to fetch the following page, and stop once `next_page` comes back as `null`, which means that no results remain.